Ingrid, an IT administrator at an engineering firm, has a draft that launches her team's scanner as one command string with a bare program name. She wants Claude Code on every developer's computer to start exactly the installed program.

For a hook (a command that Claude Code runs on the developer's computer) set in the JSON of the Enterprise Admin Console's **Claude Code** page, she should give a full path in `command` and put the arguments in `args`. Claude Code then starts the program directly, without a shell. The inner hook entry looks like this:

```json
{
  "type": "command",
  "command": "/opt/corp/bin/license-scan",
  "args": ["--stdin"],
  "onFailure": "block"
}
```

Console hooks need Claude Code 2.1.336 or later. Ingrid must also install the program at that path on each computer herself, because the console delivers only the setting.